Claude Managed Agents (beta) cloud sandboxes carry more languages than Python, Node.js, and Ruby. Go is version 1.27 with Go modules. Rust is the stable toolchain through rustup, with Cargo. Java is OpenJDK 21, with Maven and Gradle. PHP is 8.3, with Composer. C and C++ are covered by GCC 13 and Clang, with make, CMake, and Ninja. All of these are pre-installed in `cloud` environments.